**Telling Claude to be briefer can't hurt anything, right? I want my agent's replies shorter so that it finishes faster.**

It can hurt, so test it. Long visible output on the Claude API has three shortening levers: specify an output shape, use structured outputs, and remove commentary between tool calls. They come with two risks. A prescribed shape can cut content that the task needs, for example when a fixed report template has no place for a caveat the reader depends on. In an agent, shorter replies also change what happens next, so the effect reaches beyond the reply you shortened. Because the change affects what the model writes across a task, evaluate it on the whole eval rather than on one request.